Error handling in a chess-coaching site's admin script branches on `error.details.error_code`. Inviting a new admin to the Claude Console organization produces a 400 with no code, and the script has no branch for it.

For an Admin API request about an admin, a 400 without a code calls for checking the credential and the sending address:

- An access token from signing in with the `ant` CLI works if the user is an admin and, with IP allowlisting on, sends it from a listed address.
- An `org:admin` token from a federation rule can't manage admins.
- An API key works only with the exception for API keys turned on, and a personal or service account key's linked account must be an admin.

If those conditions are met, the organization might not support managing admins through the API. Try the Claude Console instead.